Consumer/Business Behavior is the fourth part of the Trend Analysis Framework used by `/market-trends`, a slash command in the research-agent demo of anthropics/claude-agent-sdk-demos. It looks at shifting preferences, new use cases and changing expectations. The fifth part, Regulatory and Policy, comes directly after it and lists three topics of its own: new regulations, policy changes and compliance requirements.